Access from Anthropic to an Enterprise Frontier Safeguards (beta) bucket in Amazon S3 happens in two stages. In the second, Amazon S3 and AWS KMS work runs under the setup's roles, principals belonging to your own AWS account. In the first, Anthropic calls `sts:AssumeRole` and `sts:SetSourceIdentity` on those roles alone, in the account with the bucket; the setup files grant its callers nothing else. The callers are IAM roles in Anthropic's AWS account starting with `anthropic-storage-broker-` or `anthropic-review-broker-`.